Taking a freshly plugged-in M5Stack ESP32 board to working software involves six steps: finding its port, identifying the model, downloading firmware, flashing it, optionally installing apps and optionally checking the hardware. The scripts that handle them are `detect.py` (the first two steps), `fetch_firmware.py`, `flash.py`, `install_apps.py` and `smoke_test.py`, whose check covers an I2C scan, LCD test pattern, speaker beep and button read. These stages, named Detect, Identify, Fetch firmware, Flash, Install apps and Smoke test, are laid out by m5-onboard, a skill in Anthropic's cwc-makers plugin (claude-plugins-official repository).